**Q: I've worked with OpenID Connect for years, and `code_challenge_methods_supported` isn't part of OpenID Provider Metadata. Surely an MCP client can ignore it when using OIDC discovery?**

You're correct that OpenID Provider Metadata doesn't define the field, but MCP requires it regardless. OpenID providers commonly include `code_challenge_methods_supported`, and the Model Context Protocol (MCP) authorization specification, version 2026-07-28, uses it to confirm support for PKCE, the verifier-challenge mechanism that protects authorization codes. An MCP client using OpenID Connect Discovery 1.0 MUST verify that the field is present in the provider metadata response, and it MUST refuse to proceed if the field is absent. The other side has a matching duty: authorization servers providing OpenID Connect Discovery 1.0 MUST include `code_challenge_methods_supported` in their metadata to ensure MCP compatibility.